A **Beta** badge, a **Beta token** label, or a missing **Connect tokens** section: any one of these on a tunnel's page in claude.ai marks it as belonging to the research preview of MCP (Model Context Protocol) tunnels. An organization in that preview can already open **Tunnels** under **Organization settings**, which makes it easy to assume that it is cleared to upgrade. It isn't. Access to Claude Enterprise MCP tunnels has to be requested from the Anthropic account team before the upgrade.